**Our credential is labelled "Billing API" and I'd like a better label. Must I resend the whole object, secret and all?**

No. An update to a Claude Tag Bundle credential leaves omitted fields as they are, so send only what you're changing. In Python, with the Claude Tag API (beta, Claude Enterprise organizations only):

```python
import anthropic

client = anthropic.Anthropic()

credential = client.beta.organization.claude_tag.bundles.credentials.update(
    "apc_01SvpyRQK3nN6eH9uhRA7n1q",
    bundle_id="capp_011CZkZjLP1cWxj5EtMmdgbq",
    display_name="Billing API (support team)",
)
```

Hosts and paths are changed through the same update call, with two cautions. Some updates, such as adding a host, must also send the secret. And any list you send replaces the stored list, so include every entry you want to keep.